**docusign-fetch.md in the contract-review skill**

`docusign-fetch.md` is a reference file belonging to the contract-review skill of Anthropic's Small Business plugin. It sits in the GitHub repository anthropics/knowledge-work-plugins at `small-business/skills/contract-review/reference/docusign-fetch.md`. Titled "DocuSign: fetching contracts for review", the file tells Claude to use the DocuSign MCP connector to pull envelopes awaiting signature, so that the contracts in those envelopes can be reviewed. It covers listing pending envelopes, downloading a document, the calls Claude must never make, and a fallback message.